**The no-redirect check for Claude connectors**

The no-redirect check is step three of the diagnostic checklist for a Model Context Protocol (MCP) server used as a Claude connector. It inspects the response headers of the MCP endpoint:

```bash
curl -sI https://your-server.example.com/your-mcp-path
```

Confirm that the response is not a `3xx` redirect to a different host. If the endpoint does redirect that way, register the redirect target as the connector URL in place of the original address.